**An older Inference hooks server gets a file frame it has no code for. That counts as a failure, so fail-closed catches it, yes?**

It normally doesn't count as a failure. The Inference hooks protocol tells an AI security server to allow any frame type that it doesn't recognize. A server written before file frames existed will usually follow that rule and answer `allow`.

That's a valid verdict, so **Failure handling** never comes into play. The setting governs what happens when the server is unreachable or times out, and here the server answered. Every file passes, whether you chose **Block the request** or **Allow the request**.

In your Claude Enterprise organization, add file-frame rules to the server first, and only then turn on **Check files** (beta).